Reusing a location that was already mandatory helped the Model Context Protocol (MCP) add a metadata discovery fallback without breaking compatibility. When SEP-985 was written (it was created on 2025-07-16), it noted that MCP already listed the fallback location as one that MUST be supported, so the proposal added no new path. That location is the .well-known metadata path for OAuth 2.0 protected resource metadata, `/.well-known/oauth-protected-resource`. Requirements in force today are set by the current MCP specification.